A game developer named Tomasz worries that a plugin which reminds Claude to save its progress will nag on every message once a conversation gets big. He asks how often the reminder actually comes.

With the Long Session plugin from the Claude marketplace, the reminder is tied to a token threshold. When the context passes that threshold, the plugin tells Claude to write a handoff, which is a document that a fresh Claude Code session can use to continue the work. According to its listing, it does this once per 50k band, so Tomasz gets one prompt within a band and not a repeat on each message. There is also a second trigger: the plugin tells Claude to write a handoff before running a plan that was approved late. If Tomasz signs off on a plan deep into a session, the handoff comes before the plan runs.